**Decision guide: will `AGENTS.md` behave like `CLAUDE.md` in this project?**

Claude Code's agents-md mod loads `AGENTS.md` according to one option, `instructionFiles`. Its README names seven remaining differences from the engine's treatment of `CLAUDE.md`, each a loader fact beyond the reach of the events that a plugin has today. The questions below cover the scope of that list and three of its entries.

**Which mode is set?** The differences apply to `claude-md-or-agents-md` (the default) and `claude-md-and-agents-md`, the two modes that load `AGENTS.md`. Under `claude-md` or `managed-only`, none of the seven is relevant.

**Do sessions use `--add-dir`?** An added directory supplies no `AGENTS.md`. The engine can load that directory's `CLAUDE.md`, so instructions that need to come along with an added directory have a route only under that name.

**Does an `AGENTS.md` contain an `@` import pointing outside the working directory?** The mod honours it only after the approval that the engine requests for a `CLAUDE.md`'s external imports has been given. Until then the import is omitted, just as a `CLAUDE.md`'s would be. The dialog that asks for this approval is raised for `CLAUDE.md` imports alone, so the `AGENTS.md` import will not bring it up.

**Do subagents read inside subdirectories that hold their own `AGENTS.md`?** The answer depends on the kind of subagent. A fork, which shares its parent's prompt prefix, matches the engine on both sides. Any other subagent is given the subdirectory's `AGENTS.md` on its first `Read` there, even if the parent loop received it earlier, while the engine would not repeat a nested `CLAUDE.md` for it.